Raw string comparison of tool inputs means checking the serialized JSON of a Claude tool call against fixed text. On the Claude API this technique is fragile: model versions escape Unicode characters and forward slashes differently, so a comparison that matched under one model can fail under a newer one. The Python example below shows two strings that hold the same value yet are not equal as text. Parsing both with `json.loads()` removes the mismatch.

```python
import json

a = '{"path": "docs/intro"}'
b = r'{"path": "docs\/intro"}'

a == b                          # False
json.loads(a) == json.loads(b)  # True
```